**`components` on a Plugins API plugin object**

`components` lists what the served version (the one members receive) of a plugin contains in the Claude Enterprise Plugins API. Each item has `type`, `name`, and `description`. Items are ordered by type in the sequence `skill`, `mcp_server`, `command`, `agent`, `hook`, `cli`, and then by name. Three types give `name` a specific meaning:

| `type` | `name` |
| --- | --- |
| `mcp_server` | Its key in the manifest |
| `hook` | The event it runs on |
| `cli` | The executable's name |

For those three types, `description` is always `null`. The `components` field itself is `null` when not recorded.